Launched by Anthropic on May 11, 2026, Claude Platform on AWS brought the Claude API to infrastructure that Anthropic manages and that customers reach through AWS. Billing ran through AWS, and requests were authenticated with IAM. At launch, its native AWS endpoints covered the full Messages API, the Files API, the Message Batches API, Claude Managed Agents, Agent Skills, code execution, and tool use.